**Q: Does Binder Gauntlet test its control proteins with some separate, lighter check, or do they get the same treatment as the new designs?**

They get the same treatment. Binder Gauntlet is the skill in Anthropic's GitHub repository anthropics/life-sciences for designing and checking de novo miniprotein binders. Its gauntlet, the set of checks that gives the skill its name, sends the control sequences in `controls/` through exactly the screen that is applied to the binder designs. That step is the gauntlet's Part A3. Part 3 of the skill's `rubric.md` then reads the design panel against those controls. In the public sample, whose target is the IgV domain of human PD-L1, the controls include positives, negatives, a ceiling pair on a different target and an optional paralogue.